**Four mistaken beliefs about running Agent Skills across a company**

Agent Skills package workflow instructions for Claude in a directory built around `SKILL.md`. Administrators who manage many of them should watch for these errors.

**"Giving every employee every Skill is simplest."** Skills are better grouped into role-based bundles, which keep each user's active set focused. An engineer's bundle might cover code review, deployment workflows and incident response. A salesperson's might cover CRM operations, pipeline reporting and proposal generation, and a finance analyst's might cover report generation, data validation and audit preparation. A Skill enters a bundle only when it is relevant to that role's daily workflows.

**"Pinning versions is good practice, so every environment should pin."** Pinning to specific versions is the rule for production. Development and testing environments should run the latest versions, because their job is to validate changes before those changes are promoted. A test environment held on an old version would not exercise the candidate.

**"Once a new version ships, the old one can be discarded."** The previous version is the fallback and should be maintained. If the new version fails evaluations in production, the team reverts to the last known-good version immediately.

**"The platform keeps our Skills consistent everywhere."** Custom Skills do not sync among the Claude API, claude.ai and Claude Code. An organization that deploys on several of these surfaces keeps the Skill source files in Git as the single source of truth and builds its own synchronization process. Without that process, an engineering team could update its code review Skill on the API while the copy in Claude Code remains unchanged.